Sending a request to the Claude API with the Anthropic C# SDK takes two steps: fill in a parameter object, then hand it to the client method that corresponds to it. When the reply arrives, the SDK turns it into a C# object. The parameter objects are the `Params` classes. For creating a message, the class is `MessageCreateParams`, the method is `client.Messages.Create`, and the return type is `Task<Message>`.

```csharp
using Anthropic;
using Anthropic.Models.Messages;

AnthropicClient client = new();

MessageCreateParams request = new()
{
    MaxTokens = 1024,
    Messages = [new UserMessageParam { Content = "Name three prime numbers." }],
    Model = Model.ClaudeOpus5_6,
};

Message reply = await client.Messages.Create(request);
```